Priya builds an agent that reconciles invoices in a desktop accounting app. To cut her bill, she marked the system prompt and tool definitions for reuse in every slot she had, yet long sessions stay expensive.

Anthropic's article "Best practices for computer and browser use with Claude" (May 13, 2026) explains the mistake. Prompt caching only helps when breakpoints, the markers that say which prefix of a request to cache, land on content that will recur across turns. The Claude API supports four cache breakpoints in total. Spending all four on a stable prefix such as the system prompt and tool definitions wastes them, because that prefix never invalidates and a single breakpoint covers it. Priya should keep one breakpoint there and move the other three onto recent conversation history.